English, Hindi, Kannada and Malayalam were the four languages a litigant could choose, at the time of Anthropic's case study, for a plain summary of a court order. Such orders are often lengthy, formal and impenetrable to non-lawyers, and even an accurate English summary does not help a Kannada-speaking farmer. Turning them into actionable takeaways and translating them is Claude's job in the WhatsApp helpline run by Adalat AI, which chose Claude Sonnet 4.5 and Haiku 4.5.